**Q: Header of the morning-plant-pulse dashboard: what's in it, and why does it list a day-start time?**

In the Claude for Manufacturing plugin, the header of the Operations Command Center that morning-plant-pulse publishes looks like this example:

```
<Site>: Operations Command Center
Fairview Plant · Updated Sep 1, 2026 04:12 · data as of Sep 1, 2026 03:52
Production day: Aug 31, 2026 · day starts 07:00
```

It shows the site, an "Updated" time, a "data as of" time, the production day and when that day starts. "Updated" is the publish time of the run; on a fallback page offered in the conversation, that word becomes "Generated." The production day and the day-boundary convention always appear because a third shift crossing midnight changes which day a number belongs to.